**Null and unknown values in `organization_type`**

`organization_type`, a field on the organizations that `GET /v1/compliance/organizations` returns in the Claude API's Compliance API, is null when an organization is of any kind other than claude.ai Enterprise, claude.ai Team or Claude Console. The known strings for those three kinds are `claude_enterprise`, `claude_team` and `claude_platform`. That list isn't closed: more values can be added, and a client should treat a value it doesn't recognize the same way it treats null.